An orchard co-op's irrigation planner contains a `while` loop that asks the agent "Are you finished?" and, when the answer seems unconvincing, replies "Keep going." The agronomists already know what a complete watering schedule must contain, but that knowledge appears nowhere in the loop.

Claude Managed Agents has a beta feature for this, called an outcome. It tells the session what the end result should look like and how its quality is measured. The agent then works toward that target, evaluating and revising on its own until the outcome is met or the allowed iterations run out.

The developer writes the agronomists' requirements as a markdown rubric, for instance "Every block has a start time and a duration," and sends a `user.define_outcome` event with a `description` and that `rubric`. An optional `max_iterations` (default 3, maximum 20) bounds the revisions, and the hand-written loop goes away.